The `stakeholder-summary` skill in the commercial-legal plugin of Anthropic's claude-for-legal repository works from the output of two other skills, vendor-agreement-review and saas-msa-review. Those skills produce the full review memo. The job of `stakeholder-summary` is to read that memo and compress it into a short summary for a business stakeholder. Its handoff instruction to Claude is direct: "Don't re-review the contract — read the review."